**Allowing a host without a credential (Claude Tag, Google Cloud)**

Allowing a host without a credential is an option in Claude Tag when **Block requests that mint new credentials** refuses a form-body `POST`. Two conditions apply: the request is sent by a web page that Claude opened, and Claude doesn't need the Google Cloud identity on the request's host.

**Warning:** on a shared host whose paths don't name the organization's own bucket or project, this lets Claude send data to other Google customers' projects, and path patterns can't prevent it.